The `id` field of an entry from `GET /v1/organizations/rate_limits`, the beta List Organization Rate Limits endpoint of the Claude API, is a string that identifies that rate-limit entry. Within one organization it stays stable. Across organizations it differs, so a value read in one organization does not match the corresponding entry in another. It should not be confused with `group.id`, which is the identifier of the rate-limit group itself.